# Design note: an organization administration tool in Rust

**Scope.** The tool is a command-line program built on the Anthropic Rust SDK (`anthropic-sdk-rust`). It wraps four groups of methods reached through `client.organization()`. Awaiting each call returns the type named here.

**Organization details.** A status command uses `client.organization().retrieve(OrganizationRetrieveParams)`. The request is `GET /v1/organizations/me`, and the result is `OrganizationInfo`.

**API keys.** The tool exposes show, edit and list commands only, because `client.organization().api_keys()` has no create or delete method. Show maps to `retrieve(ApiKeyRetrieveParams)` and edit maps to `update(ApiKeyUpdateParams)`. Both address `/v1/organizations/api_keys/{api_key_id}`, by `GET` and `POST` respectively, and return `ApiKey`. List maps to `list(ApiKeyListParams)`, which returns `Page<ApiKey>`.

**External keys.** This group is larger, with six methods on `client.organization().external_keys()`. `create(ExternalKeyCreateParams)` posts to `/v1/organizations/external_keys`. `retrieve(ExternalKeyRetrieveParams)` and `update(ExternalKeyUpdateParams)` use `GET` and `POST` on `/v1/organizations/external_keys/{external_key_id}`. All three return `ExternalKey`. Listing returns `Page<ExternalKey>`, and deleting returns `ExternalKeyDeleteResponse`. A check command wraps `validate(ExternalKeyValidateParams)`, which sends `POST /v1/organizations/external_keys/{external_key_id}/validate` and returns `ExternalKeyValidateResponse`.

**Federation issuers.** These methods are at `client.organization().federation().issuers()`. `create(IssuerCreateParams)` posts to `/v1/organizations/federation_issuers`, while `retrieve(IssuerRetrieveParams)` and `update(IssuerUpdateParams)` use `GET` and `POST` on `/v1/organizations/federation_issuers/{federation_issuer_id}`. Each returns `FederationIssuer`, and `list(IssuerListParams)` returns `Page<FederationIssuer>`. The tool offers an archive command and no delete command, since the accessor has `archive(IssuerArchiveParams)` and lacks a delete method. Archiving is a `POST` to the issuer's path with `/archive` appended, and it returns the `FederationIssuer` type.